**Can a Claude Code hook give Claude context just by echoing text?**

*I want Claude to know some project notes when a session begins. Do I need JSON for that?*

Plain text is enough on certain events. When a `UserPromptSubmit`, `UserPromptExpansion`, `SessionStart`, or `PostModelSwitch` hook exits 0, Claude Code adds its plain-text stdout as context that Claude can see and act on. A `SessionStart` hook fits your case:

```bash
echo "Run npm test before finishing a change."
exit 0
```

Stdout that failed to parse is not added, so avoid text that begins with `{` and ends with `}` without being valid JSON. `PreCompact` sends stdout somewhere else: there it becomes instructions for the compaction summary.